**Claude got a deal stage wrong on one slide. Should I start a fresh chat and regenerate? And if the deck mentions a price, is that good to quote?**

Stay where you are. When something in a deck Claude built is wrong, tell Claude in the same chat and ask it to correct the deck. For example, you could write that one deal's stage on the coverage slide doesn't match the CRM and ask for the slide to be fixed.

On pricing, Claude preparing the deck doesn't settle what you offer. Any price or commitment you give a customer is your own decision as the seller, so decide on it yourself before it reaches them.